**Flashcards: the default workspace in Linked billing**

Each card concerns an OAuth app set up in the Claude Console for Linked billing, a Claude Platform beta that bills Claude usage to your customers' own organizations.

**What does `connection_token_workspace_id` control?**
It names the workspace, inside your organization, where requests carrying a customer's access token run. Its Console label is **Default workspace for platform auth mode OAuth tokens**.

**Can an app that never uses customer access tokens skip it?**
No. Every new app needs a default workspace.

**Why might the setting be missing from the Client authentication tab?**
It shows up only after an operator service account, the account allowed to bill linked customers, has been saved.

**How is it set?**
Click **Choose workspace** beneath the operator account, select a workspace, and click **Save**. The workspace must not be archived, and the service account must be a member.

**Which workspace always qualifies?**
The built-in one named **Default**, because every service account belongs to it.

**What happens if a customer links while it's unset?**
The final step, exchanging a one-time code for a connection, returns `unauthorized_client`. The code remains usable, so it can be sent again within its 5 minutes once the workspace is set.

**What check catches this beforehand?**
On the app's page, confirm that no warning says the app can't authenticate. **Client authentication** should display the identity provider, **Expected audience**, operator service account and default workspace. **Permissions** should show `billing:attribution` on, plus **Offline access** if you chose refresh tokens.

**Can linking begin right after saving?**
Wait a few minutes first. A saved change can take that long to reach `auth.claude.com`.